**`password` versus `passWord` when joining a Zoom meeting on the web**

The two integration modes of the Zoom Meeting SDK for Web spell the meeting password differently. Full-page Client View uses `passWord` with a capital W, while embeddable Component View uses lowercase `password` in `await client.join()`. That call cannot go without a `signature`, an `sdkKey`, a `meetingNumber` given as string or number, and a `userName`. A host's ZAK token goes in `zak`, a registration token goes in `tk`, and `userEmail` may be added optionally.

```ts
await client.join({
  signature,
  sdkKey,
  meetingNumber,
  userName,
  password,
});
```